Two colleagues who each open their organization's setup for Claude's Slack incident work will find the same settings, because an organization has one on-call, shared by everyone with access to the page. To get there, they either click **On-call** in the sidebar of **Code** in claude.ai or go straight to `claude.ai/oncall`. That address is the setup page for Claude Tag on-call, which is offered on the Team and Enterprise plans.